Dev operates a pool of machines that run Claude Code Remote sessions on self-hosted runners. When he takes a host out of service for maintenance, he sends the runner SIGTERM, and he wants those planned exits reported as host drains.

Claude Code 2.1.271 (September 14, 2026) added a flag to `claude self-hosted-runner` for this:

```
claude self-hosted-runner --drain-marker-file /var/run/host-draining
```

The path is his choice. If that file exists at a SIGTERM drain, the runner reports its exit to the server as a host drain. His maintenance script therefore creates the file first and sends SIGTERM second.

The flag affects telemetry only. It changes how the exit is reported to the server, so Dev should not rely on it to alter how the runner shuts down.